**We run Claude Platform on AWS. I copied the bearer-token curl for listing external keys from a colleague who uses api.anthropic.com. Is that the same call for us?**

The path matches, but the host and authentication differ. On Claude Platform on AWS, the beta List External Keys request goes to a regional `aws-external-anthropic` host and is signed with AWS SigV4 (Signature Version 4) using your AWS credentials:

```bash
curl https://aws-external-anthropic.$AWS_REGION.api.aws/v1/organizations/external_keys \
    -H 'anthropic-version: 2026-10-21' \
    --aws-sigv4 "aws:amz:$AWS_REGION:aws-external-anthropic" \
    --user "$AWS_ACCESS_KEY_ID:$AWS_SECRET_ACCESS_KEY" \
    -H "x-amz-security-token: $AWS_SESSION_TOKEN" \
    -H "anthropic-workspace-id: $ANTHROPIC_AWS_WORKSPACE_ID"
```

`$AWS_REGION` appears twice, in the hostname and in the `--aws-sigv4` string. The access key ID and secret go in `--user`, the session token goes in `x-amz-security-token`, and the workspace ID goes in `anthropic-workspace-id`. The call returns the external key configs in your organization.